An engineer at a freight brokerage wants to run Claude agents on servers that his company operates, with a recurring job that reviews carrier quotes each evening. He has been looking for a way to turn this on by himself and wonders whom to ask.

The product he wants is self-hosted Claude Managed Agents, where the company's own server starts agent sessions, including the timed runs called scheduled deployments. Access is by request, and the request goes to the company's Anthropic account team.

One check is worthwhile before he writes to them. If he belongs to a Claude Console organization that already has access to self-hosted Claude Managed Agents, he can sign in to the Claude Console at https://platform.claude.com and switch to that organization. If none of his organizations has access yet, contacting the Anthropic account team is the way to request it.